After two sessions, Priya's marketing trainees can explain what goes on when someone hands a task to an AI assistant, yet their own habits have not improved. She suspects that she has been teaching only half of the subject.

Claude Academy's course on teaching AI Fluency addresses this gap. The AI Fluency Framework works on two levels. As a descriptive model, it describes what happens when people work with AI. As a normative guide, it steers people toward better practices. The course calls understanding this dual nature crucial for teaching, because students need to grasp both how AI interactions work and how to improve them. Priya's sessions covered the descriptive level, so her next ones should also use the framework's competencies (Delegation, Description, Discernment and Diligence) as guidance for how the trainees can work better.